A pharmacist building a renal dosing review extracts creatinine values, visit dates and a yes-or-no dialysis field from clinic notes. She wants to know which flag to look at for each kind of field.

The validation step of the clinical-note-extract skill, found in the healthcare plugin of Anthropic's anthropics/healthcare repository, dispatches on each field's `check.kind`. A `range` check compares `value` with `[min, max]` and `unit` with `check.unit`, then attaches `range_flag`, which suits her creatinine and also tests its unit. A `date` check confirms that `value` parses as a date and attaches `date_ok`, covering her visit dates. The `pattern` and `enum` checks match the value and attach `check_ok`, so her dialysis field fits `enum`. Any other kind, or a field with no `check` at all, has nothing attached from this part of validation.